**Why a member can lack a feature that the organization has enabled**

In a Claude Enterprise organization, web search might be on at the organization level while one member still can't use it. The explanation can lie in that member's role. People with the User role pick up organization-enabled capabilities automatically, but people whose role is set to "Custom" inherit none of them. For those members, access comes only from explicit grants, so an admin should check that a custom role containing the capability is assigned to at least one of the member's groups.